Seven event types, under three prefixes, can be delivered to an organization webhook endpoint in the Claude API beta (`anthropic-beta: webhooks-2026-10-07`). The `external_key` prefix has `external_key.failed` and `external_key.recovered`. The `external_storage` prefix has `external_storage.failed` and `external_storage.recovered`. The `user_profile` prefix has three: `user_profile.enforcement_action_opened`, `user_profile.enforcement_action_resolved` and `user_profile.program_status_updated`. A caller of `POST /v1/organizations/webhooks` picks one or more of them and lists them in the `enabled_events` array.